Delete Session (Amazon Bedrock), the Claude API beta endpoint that permanently deletes a Managed Agents session, is addressed at a regional AWS host in its documented curl example. The request uses the `DELETE` method with this URL:

```
https://bedrock.$AWS_REGION.amazonaws.com/anthropic/v1/sessions/$SESSION_ID
```

`$AWS_REGION` supplies the region in the host name, and `$SESSION_ID` supplies the identifier of the session to delete.